Knowing what is technically possible with a vendor's product informs what Claude tells a business owner next, and that is the sole reason Anthropic's Small Business plugin has it look for API documentation. Hand-building against the API is ruled out. The search for a way to connect carries on to the following discovery section whether an API was found or not. This rule belongs to the plugin's build-connector skill.